Recent deploys, dependency updates, and config changes are top suspects when something breaks, so a person asking for debugging help should say what changed. An error message should also be given word for word and not paraphrased, since its exact text matters. Both pieces of advice come from the tips in the `/debug` skill of Anthropic's Engineering plugin, published in the knowledge-work-plugins repository.